During launch week, the developer of an event-ticketing chatbot notices that the live environment was saved with the encryption key meant for staging. He looks for a way to swap in the right one.

No swap exists. On Claude Platform, attaching a customer-managed key (CMEK), a key the customer holds and Anthropic encrypts data with, is permanent: it can't be detached or exchanged. Access comes through Enterprise Frontier Safeguards (beta) or Enterprise Data Controls. Using a different key takes a new workspace.

After the correct key is created and registered with Anthropic, an Organization Admin opens the Data retention page in the Claude Console, selects the new workspace at the top, picks the key under **Encryption key**, and saves. The developer then moves the chatbot's traffic over. Attaching comes first, since a key can take up to a day to take effect on a workspace already serving traffic.